**Claude API rejects cross-origin requests from a web app**

When browser code calls the Claude API directly and its cross-origin (CORS) requests are rejected, the organization's data handling arrangement is one thing to check. The fix for an affected web application is to move the API calls to a back end that the developer runs and send them from there. Direct browser access is unavailable to any organization with a legacy zero data retention (Legacy ZDR) arrangement.